**Design note: permanent and delayed choices in an EFS rollout**

Several settings in Enterprise Frontier Safeguards (EFS, beta on Claude Platform) either can't be undone or don't apply at the moment of saving. A rollout plan should separate the two.

**Permanent**

*The bucket.* EFS requires a bucket you own. After any workspace starts using it, the bucket is bound to that organization. Treat this as lasting.

*The key.* A customer-managed key is optional, and skipping it means the workspace uses an Anthropic-managed key. To use your own, create it in your key management service, register it under **Encryption keys** in the **Organization** view of the Claude Console's Data retention page, then select it under the workspace's **Encryption key**. The attachment is permanent and turns off some features, so review the limitations of customer-managed keys before saving.

**Delayed**

*The key on a live workspace.* Where traffic is already flowing, up to a day can pass after saving before the key takes effect.

*The bucket selection.* Sealed Safety Data, meaning prompts, responses and model reasoning encrypted in Anthropic's format, might go to Anthropic-managed storage until the selection takes effect. This holds for new workspaces and for organizations with a Legacy Zero Data Retention (ZDR) arrangement. Limit traffic to non-sensitive tests until 10 minutes have passed since the first new object under `slab/` or `safeguards-data/slab/`. The exception is an existing **Legacy ZDR** workspace getting its first bucket: during the wait, Anthropic keeps no more of its data than Legacy ZDR does.